Kwame administers repositories for a logistics company. He created a ruleset on a `staging` branch that requires pull requests with zero approvals, expecting automated reviews to start using the instructions stored on that branch. Nothing changed.

Having a ruleset isn't enough for Code Review to treat a branch as protected when it reads `REVIEW.md`. The ruleset must turn on one of two rules:

* **Restrict updates**
* **Require a pull request before merging**, with at least one required approval

The second rule has an extra condition on branches other than the default: the ruleset must also dismiss approvals on a new push or require approval of the last push.

Because `staging` isn't his default branch, Kwame raises required approvals to one and enables dismissing approvals on a new push. Turning on **Restrict updates** would also have made the ruleset count.